**Four kinds of DOCX request and where their guidance lives**

Creating a new document calls for docx-js, with `DOCX-JS.md` as the linked guide. Making a simple edit means changing the XML directly, an instruction short enough to stay in `SKILL.md`, the main file of the Agent Skill. Tracked changes are covered in `REDLINING.md` and OOXML specifics in `OOXML.md`, two files that Claude leaves unread unless the user's request involves them. Anthropic's DOCX example uses this routing to demonstrate the pattern named conditional details.